**A request with no Okta details in it**

Nothing in this Python call to the Claude API mentions Okta, although an Okta identity authenticates it:

```python
message = client.messages.create(
    model="claude-opus-5-6",
    max_tokens=1024,
    messages=[{"role": "user", "content": "Hello, Claude"}],
)
```

The Workload Identity Federation settings live in how `client` was created. Five arguments describe them: `identity_token_provider` (a function returning an Okta JWT, such as `fetch_okta_token`), `federation_rule_id`, `organization_id`, `service_account_id` and `workspace_id`. They belong to the object passed as `anthropic.Anthropic(credentials=...)`, whose class comes from `from anthropic import WorkloadIdentityCredentials`.